**Sending work in progress without pushing it**

Omar's repository is on GitHub and his Claude Code cloud sessions normally clone it from there. Today he has half-done edits he isn't ready to push, yet he wants the cloud to run the tests against them. His usual workaround is a throwaway commit on a temporary branch.

The `CCR_FORCE_BUNDLE` environment variable avoids that. Setting it to `1` makes Claude Code upload a bundle of the local repository even when it would otherwise clone from the remote:

```bash
CCR_FORCE_BUNDLE=1 claude --cloud "Run the test suite and fix any failures"
```

For a full clone, the bundle carries history across all branches plus uncommitted changes to tracked files. Untracked files are left out unless he runs `git add` on them. On macOS, Linux, and WSL, uncommitted changes to some credential and key files are also excluded.